A regional chain of veterinary clinics builds its appointment assistant on Claude, and one engineer spends every Monday clicking through settings: inviting new developers, changing roles, adding people to workspaces. She wants a script to do it.

The Anthropic Admin API is made for that work. It lives under `https://api.anthropic.com/v1/organizations/*` and manages the organization itself. It does not send messages, so the assistant's conversations don't pass through it. Its scope includes members and roles, invites, workspaces and workspace members, API keys, rate limit reports, usage and cost reports, service accounts, workload identity federation (WIF) and customer-managed encryption keys (CMEK).

Her onboarding script can therefore handle invites, roles and workspace membership through these endpoints. One nearby need sits elsewhere: user profiles for end customers, such as the pet owners who use the assistant, belong to a separate API.